To unit-test a fitness-coaching backend offline, a developer needs a fixture that mimics the reply received right after asking Claude to reorganize the agent's notes.

The feature is Dreams in Claude Managed Agents (research preview on the Claude API), which rebuilds a memory store using past session transcripts. Creating a dream returns the full `dream` resource in its `pending` state:

```json
{
  "type": "dream",
  "id": "drm_01AbCDefGhIjKlMnOpQrStUv",
  "status": "pending",
  "inputs": [
    { "type": "memory_store", "memory_store_id": "memstore_01Hx..." },
    { "type": "sessions", "session_ids": ["sesn_01...", "sesn_02..."] }
  ],
  "outputs": [],
  "model": { "id": "claude-opus-5-6" },
  "instructions": "Focus on coding-style preferences; ignore one-off debugging notes.",
  "session_id": null,
  "created_at": "2026-04-29T17:04:10Z",
  "ended_at": null,
  "archived_at": null,
  "usage": {
    "input_tokens": 0,
    "output_tokens": 0,
    "cache_read_input_tokens": 0,
    "cache_creation_input_tokens": 0
  },
  "error": null
}
```

A faithful fixture keeps `outputs` empty and writes `model` as an object with an `id`, not as a string. It leaves `session_id`, `ended_at`, `archived_at` and `error` null, and sets all four `usage` counters to 0.